Which flags does the command for retrieving an agent accept? The Anthropic CLI (`ant`), the shell tool for the Claude API, can answer that itself, and it answers the same question for every other subcommand. Type the subcommand and finish the line with `--help`:

```sh
ant beta:agents retrieve --help
```

If the open question is one level higher, meaning which resources exist at all, run `ant --help` with no subcommand.